Seconds saved say nothing about answer quality. A developer who times one Claude API request with a change on, or estimates the change's effect from logs, has learned only about speed. In a measured latency search, such a change must therefore meet the quality eval once: either as part of a set of changes run together, or when every kept change is taken out one at a time. These low-cost measurements are still the intended first step, because each individual change is measured by the cheapest route that can see it.